An administrator may want a record of each time Anthropic personnel view the organization's covered Claude API content, or may be unsure whether such a record is already being produced. Both cases go to the same person, the organization's Anthropic account representative. The representative handles the request for the feature and can say whether it is already on. The feature to ask about is Access Transparency, which is available to eligible customers.